**RUM data in the Datadog connector for Claude: supported? And is there any feedback tool?**

Both appear in the tool list. The Datadog connector for Claude has two tools for RUM events, `search_datadog_rum_events` and `aggregate_rum_events`. They mirror the connector's general event pair, `search_datadog_events` and `aggregate_events`, with "rum" added to each name. For feedback, the connector lists `submit_mcp_feedback`, which is the last of the 24 tools shown on its Claude marketplace page and the only one named for feedback instead of a kind of Datadog data.